Monday morning, a patent paralegal has to brief his supervising attorney and needs the firm's client assets sorted by how urgent they are. Running `/ip-legal:portfolio --report`, a command of the portfolio skill in the ip-legal plugin of Anthropic's claude-for-legal repository, gives him a deadline report in five sections:

- 🔴 lapsed / in grace
- ⏰ due within N days, where N is the report window (90 by default)
- 🟡 upcoming, meaning beyond 30 days but within N days
- 🌐 agent-managed, for assets handled by a foreign associate or outside counsel
- ❓ unknown, for assets whose deadline cannot be computed

A summary at the end gives three items: total assets tracked, deadlines in the window, and the date of the last audit. He can read the top section aloud first and use the summary to say how much of the portfolio the briefing covers.